`ZoomVideoSDKBot` is the executable produced by the Zoom Video SDK Linux session-join example in the partner-built Zoom plugin of Anthropic's knowledge-work-plugins repository. It is built with CMake: a `build` directory is created and entered, `cmake ..` configures the project, and `make` compiles it. The finished program is run from the `bin` directory, which the example reaches from `build` with `cd ../bin`.

```bash
mkdir build && cd build
cmake ..
make
cd ../bin
```